Approval can be made a precondition for an agent's web activity in Claude Managed Agents, so that a search through `web_search` or a page fetch through `web_fetch` goes ahead only once it is approved. This is useful to know when turning on web tools for a self-hosted server, where queries and URLs can carry session text outward. The feature that provides the approval requirement is called permission policies.